**Files in and files out of a Managed Agents session**

Say an agent should read a spreadsheet and produce a chart. The input can't be edited in place, because Files API uploads mounted in the Managed Agents sandbox as session resources are read-only, under `/mnt/session/uploads`. An image or document can also arrive by `file_id` in an `image` or `document` block of a `user.message` event. To make the finished chart downloadable with the Files API, the agent writes it to `/mnt/session/outputs/`.